# The point of no return in customer-managed key setup

Bringing a Google Cloud KMS key to Claude as a customer-managed encryption key (CMEK) includes one action that cannot be reversed. Where that action falls depends on the product, and a checkbox marks it: in both Claude Platform and Claude Enterprise, you confirm that you have read the CMEK documentation as part of the irreversible step.

## Claude Platform: the attachment

On Claude Platform, the commitment is made per workspace, after the key has been added. On the Claude Console's Data retention page, the administrator chooses the workspace from the dropdown menu at the top, selects the key under **Encryption key**, and clicks **Save**. The checkbox comes next, followed by **Confirm**. The message **Workspace settings updated.** reports the result. From then on, the key can neither be taken off that workspace nor swapped for another.

## Claude Enterprise: the addition

Claude Enterprise has no workspace step, because CMEK covers the entire organization and only one key can be added. The commitment therefore comes earlier. The checkbox appears in the **Add key** dialog box, before **Continue**, and once the key is added the organization cannot remove or replace it.

The reach is also wider. Adding the key turns off or changes some features for every user in the organization. An Owner who wants to experiment with CMEK before adopting it should do so in a separate organization.

| Product | Irreversible action | Checkbox position |
|---|---|---|
| Claude Platform | Attaching the key to a workspace | After **Save**, before **Confirm** |
| Claude Enterprise | Adding the key | Before **Continue** |